**Our GKE cluster got upgraded past 1.37.2-gke.1325000 and now no sandbox starts. We never migrated off `v1alpha1`. I should just run the normal migration now, right?**

No, don't begin with the move. GKE 1.37.2-gke.1325000 and later remove the Agent Sandbox add-on's `v1alpha1` API, and a self-hosted Claude Managed Agents install that hasn't moved to `v1beta1` can't start any sandbox there. That matches what you're seeing. The path for these versions is the procedure to recover the cluster. Holding upgrades and then moving to `v1beta1` is the path for clusters on GKE versions before 1.37.2-gke.1325000, where `v1alpha1` is still served.